A recruiter named Amara has tried Claude Cowork on a few general requests and now wants something closer to the job she does. She has heard that add-ons exist but can't find where to get them, and she isn't sure how she would test one.

The add-ons are called plugins. In Claude Cowork, a user installs them by going to Customize → Plugins. The Claude Academy course "Introduction to Claude Cowork" recommends two steps for a first attempt: install the plugin closest to your role, then run it against this week's version of your work. Amara would open Customize → Plugins, pick whichever plugin sits nearest to recruiting, and install it. For the test, she would use the hiring work that is on her desk this week.